Kofi has a habit of highlighting lines while he reads code in VS Code. When he then asks Claude Code an unrelated question, the highlighted lines get added to his message, and he would rather they didn't.

Claude Code 2.1.300 added a VS Code setting for this, `claudeCode.attachSelection`. Its purpose is to stop text selected in the editor from being added to the user's messages. The changelog lists it among the VS Code entries for that release.

Kofi updates to 2.1.300 or later, finds `claudeCode.attachSelection` in his VS Code settings, and uses it to stop the attachment. He can then keep highlighting as he reads, and his selection no longer travels with the questions he sends to Claude Code.